Server logs from a web hosting company are summarized in bulk by Claude Haiku 5.5. To send fewer requests, an engineer began merging many small logs into giant prompts of about 150,000 tokens, and the bill climbed sharply.

The jobs run on the Batch API, Claude's asynchronous option for large volumes, where the Claude Haiku 5.5 price depends on prompt length. Prompts up to 100,000 tokens cost $0.05 input and $0.25 output per million tokens. Prompts over 100,000 tokens cost $0.25 input and $1.25 output, five times as much.

Prompt length counts all of a request's input tokens, including cache reads and cache writes, and each request is priced on its own. Splitting the merged logs so that every prompt stays at or below 100,000 tokens brings the job back to the lower rates.